Enterprise-managed auth, which lets admins on Claude's Team and Enterprise plans authorize connectors for a whole organization, leaves token management to the systems on the other side of the connection. The connected authorization server manages token lifetimes and lifecycle. For a connector that uses IdP-managed auth, where the organization's identity provider signs users in, the identity provider manages them as well.